**Code review: MCP changes to a Claude Code user settings file**

A developer proposes this `~/.claude/settings.json`, along with `"timeout": 600` on a slow build server in `.mcp.json`:

```json
{
  "env": {
    "MCP_TOOL_TIMEOUT": "600",
    "MCP_SDK_GENERATION": "v1",
    "HTTPS_PROXY": "http://proxy.example.com:8080"
  }
}
```

**On `MCP_TOOL_TIMEOUT`.** The unit is milliseconds, so 600 is not ten minutes. Claude Code floors any value of this variable below 1000 to one second, which leaves a one-second execution timeout for MCP (Model Context Protocol) tools. Remove the line or write `600000`.

**On the per-server `timeout`.** This field normally overrides `MCP_TOOL_TIMEOUT` for its own server, but a value under 1000 is ignored rather than floored. As written, the build server gets no override. Use `600000`. That brings a second benefit on Claude Code v2.1.203 or later: a per-server `timeout` of at least 1000 becomes the minimum idle window for that server's tool calls, and `CLAUDE_CODE_MCP_TOOL_IDLE_TIMEOUT` cannot abort them earlier.

**On `MCP_SDK_GENERATION`.** Please justify `v1`. It holds every MCP server, not just one, on the earlier handshake (compatibility mode), gives up MCP tasks, and weakens the MCP OAuth sign-in checks. Claude Code reads it once per process, so relaunch `claude` after changing or removing it.

**On the proxy.** The change description says `internal.example.com` should be reached without the proxy, yet nothing here arranges that. Add `"NO_PROXY": "internal.example.com"`. `NO_PROXY` holds the domains and IPs to which Claude Code issues requests directly, bypassing the proxy.